**To run a Claude Managed Agent on a timer, I shouldn't need an external cron service, since scheduling is built in. Correct?**

Correct, according to the CLAUDE.md file in Anthropic's launch-your-agent repository, which describes scheduled deployments as native to Claude Managed Agents. A scheduled deployment is created with this request, supplying a cron expression plus a timezone:

```
POST /v1/deployments
```

You test it by making a manual `/run` call. The same file notes that `-X POST` should be given explicitly. The repository's Claude Code skill, `launch-your-agent`, uses this mechanism when the agent it helps build should run on a clock.